Lena maintains two release lines of a database helper and wants to know which one the listing will present as the newest after she publishes. In the MCP Registry (in preview), which lists Model Context Protocol (MCP) servers, this is decided at publication time from the `version` string in `server.json`. The registry attempts to read that string as a semantic version, the semver.org format such as `1.0.0`. When parsing succeeds, the version is sorted, and it receives the "latest" mark only if that is appropriate. When parsing fails, the version is always marked "latest". Lena gets ordering by version number only by keeping her strings in semantic form; a string such as `2025-06-18` takes the mark in every case.